**Q: I'm looping over everyone in our company to create `anthropic_workspace_member` resources, org admins included. Why does the API reject some of them?**

Organization admins and billing members shouldn't be in that loop. They already hold a role in every workspace, so the API refuses both adding them to a workspace and removing them from one.

In the Anthropic Terraform provider, `anthropic_workspace_member` is meant for people whose organization role is something like user or developer. Filter your list down to those people before creating the resources. For them the resource manages workspace membership through the Admin API, and `terraform destroy` removes the user from the workspace.